**Design note: acceptance criteria for OAuth over an MCP tunnel in Claude Enterprise**

This note defines when a rollout of an OAuth-protected MCP server behind an MCP tunnel counts as verified. An MCP tunnel gives Claude access to the server on a tunnel hostname that accepts connections only from Claude. The criteria apply whichever way Claude finds the OAuth endpoints: through the **Tunnel OAuth configuration** connector setting, or through split metadata, in which the authorization server's and MCP server's metadata documents are edited to point Claude at tunnel hostnames.

**Criterion 1: the connector reaches the connected state.** A tester connects the MCP server's connector from their own connector settings in claude.ai, signs in, and grants access. The pass condition is that claude.ai then lists the connector as connected. Connecting is a different action from adding the connector, which an Owner does in **Organization settings > Connectors**.

**Criterion 2: the server's tools are checked.** After sign-in passes, the tester tests the tunnel with a tool call. We track this on its own line because the first criterion concerns OAuth, while this one concerns the tools on the MCP server.

**When criterion 1 fails.** A connector that isn't connected after sign-in and approval is diagnosed by symptom. The tester describes what happened and locates that symptom in the MCP tunnel sign-in troubleshooting entries.

**Sign-off.** The rollout record should name the endpoint method in use, the connector status that the tester saw, and the outcome of the tool call.